**What makes an [AUDIT] line valid in the math-proof siege ledger?**

In the claims ledger kept by `/math-proof:siege`, the multi-agent skill of the math-proof plugin, an [AUDIT] line records the certification returned by a verify query, a worker task that checks a proof step by step. Each line must come from a separate verify query, and that query must have checked the complete written proof chain, not a sketch or outline. The line names the query's locator, such as `round3_q2`, and cites either the [GOAL] line (the ledger entry for the run's headline claim) or a line that the [GOAL] line cites. Citations use the ledger id, written "entry 12" or "#12". At least one [AUDIT] line has to cite the [GOAL] line itself.